Claude can notice a missing import, syntax error or type error caused by its own change without running a compiler, provided that a language server is running for that language in a Claude Code terminal session. The server reports errors and warnings on the files it handles, and Claude receives them after editing or writing those files. These post-edit diagnostics come from a code intelligence plugin such as `typescript-lsp`, together with its server binary. In cloud sessions Claude Code starts no plugin language servers, so Claude gets no diagnostics there.